**Q: I manage a support team, and my worry with drafting tools is that they promise things we never approved. Does /draft-response in Anthropic's customer-support plugin check for that?**

Its instructions do include that check. Before presenting a draft, the skill tells Claude to verify that it contains no commitments beyond what is authorized. The same checklist asks Claude to confirm that the draft includes no product roadmap details that shouldn't be shared externally. Three more items sit alongside those two: the tone has to match the situation and relationship, references to previous conversations have to be accurate, and next steps and ownership have to be clear. These checks belong to the fourth step of the skill's workflow, "Run Quality Checks".